Marcus is an operating partner with a dozen companies asking for help adopting AI and only so many days in the quarter. He has each company's quarterly update and financials, and he needs to decide where his hours would count most.

The ai-readiness skill in the Private Equity plugin for Claude is aimed at that decision. It scans the portfolio for the highest-leverage AI opportunities and ranks where to deploy operating-partner time. As input, it ingests quarterly updates and financials across multiple portfolio companies, so the ranking looks across the portfolio rather than at one business.

The plugin also lists a slash command of the same name, described as "Scan the portfolio for the highest-leverage AI opportunities":

```
/ai-readiness
```

Marcus supplies the updates and financials and uses the ranking to plan his time.